**Q: I look up files in a Compliance API Artifact version ZIP by their `original_path`, and a few aren't found. Why?**

`original_path` is the file's path in the version, not in the archive. A name that could not be saved or opened safely on every operating system is changed on export, so use `exported_as` to find a file.

In `files.json`, the index of an archive from `GET /v1/compliance/apps/code/artifacts/{artifact_id}/versions/{version_id}` with `multi_file_format=zip`, each entry in `files` has:

- `original_path`: the path in the version.
- `exported_as`: the path in the archive, made of the top-level folder, then `files/`, then `original_path`.
- `sha256`: lowercase hex.
- `size_bytes`: the size before compression.
- `mime_type`.